**What to read before adopting pause and resume**

A developer asked which legal text covers pausing Claude requests can point to two places. One is the agreement that the customer holds with Anthropic, for example the Commercial Terms of Service. The other is a particular part of the Service Specific Terms, the section called Beta Services. Both apply because the capability is offered as a beta, under the header `resumption-2026-10-08`. Its name on Claude Platform is Resumable Messages.